Checking the current state of a Claude Managed Agents session, or its usage, requires only the session's ID. From Python, fetch the session and read `session.status` and `session.usage`; the method for that is `client.beta.sessions.retrieve(session_id=...)`. If you want a listing of sessions instead of one record, the beta sessions namespace provides `client.beta.sessions.list()`.

```python
listed = client.beta.sessions.list()

one = client.beta.sessions.retrieve(session_id="sesn_011CZxAbc123Def456")
print(one.status)
print(one.usage)
```